**Two conditions for revoking an MCP tunnel CA**

Revoking a certificate authority (CA) on a Claude Enterprise MCP tunnel waits on two conditions. First, no replacement is in progress, and a replacement halted by the two-CA limit doesn't count as in progress. Second, each install is shown to work on the remaining CA by passing a tool call test. Installs that serve no requests, or whose CA has expired or been revoked, are excused from testing, though their CAs remain listed as in use. For research preview tunnels, release 3.0.0 or later is required.